**Q: I assumed Claude in Slack just refuses any connector action that needs my sign-off. Has that changed? And would the whole thread see what it's asking me?**

It changed in the Claude Code 2.1.300 release on October 14, 2026. Claude Tag added a private card in Slack threads, with the choices Allow once and Deny, for connector actions that need your approval. With that card, Claude asks you instead of refusing. Because the card is private, other people in the thread only see that Claude is waiting on you; the approval card itself is shown to you. Choose Allow once to let that action go ahead, or Deny to turn it down.